**Q: Our gateway service routes every Claude API call, and I'd like the "try another model" decision to live there too. Is that allowed, or does Anthropic have to do the rerouting?**

Your gateway can own it. On Claude Platform, application code can spot a refusal (a request the model declined) and send the same request to a different model itself. Server-side fallback and the SDK's client-side middleware are the other two ways of falling back.

Owning the retry means owning its parameters. If the original request set `speed: "fast"` for fast mode, delete `speed` to retry at standard speed. Keep it only where you have fast mode on the fallback model, along with any beta that it needs. Anthropic's example "Retrying a refused request on another model" demonstrates the approach.